**Q: My Claude Code plugin has a SessionStart hook that returns a title and a first message. The JSON looks valid, yet neither showed up in the session where the plugin got installed. What went wrong?**

Timing is the likely cause. Claude Code ignores both `initialUserMessage` and `sessionTitle` from a plugin that finishes installing after the SessionStart hooks have run. If your plugin's hook supplies either field, install the plugin before the session starts.

Check each field's own conditions as well. `sessionTitle` applies when the hook's `source` input is `"startup"`, `"resume"`, or `"fork"`. `initialUserMessage` is used in non-interactive mode with the `-p` flag and in Agent SDK, VS Code extension, and cloud sessions.